AI Fluency for Scientists (beta), a Claude Academy course, is written for working scientists in the life sciences. That audience covers three kinds of work: bench, computational and clinical. Learners do not need any AI experience to start, so a life scientist who has never worked with an AI tool is within the intended audience.